**Q: I already tell Claude exactly what deliverable I want. But sometimes I also care how it gets there. Does the AI Fluency Framework have a name for that?**

That is Process Description. In the AI Fluency Framework, taught in the Claude Academy course "AI Fluency: Framework Foundations", it means guiding how Claude should approach or think about a task. It includes any specific methods, frameworks or steps that you want Claude to follow.

What you already do, stating the deliverable, is Product Description. Process Description adds the route. If you are comparing three vendors, for instance, you could ask Claude to list the evaluation criteria first, assess each vendor against them second, and only then give a recommendation. The course suggests asking yourself, task by task, how Claude should approach the work.